After years of automated tools handing him long lists of style complaints, Rashid, a backend lead at a ticketing company, has a habit of re-checking every reported problem by hand to see whether it is real. For a risky rewrite, he wants that checking done for him.

Claude Code's two review commands get their depth in different ways. The local `/code-review` goes as deep as its effort argument tells it to, so its depth scales with that setting. `/code-review ultra` starts ultrareview, a research preview feature in which a fleet of reviewer agents explores the change in parallel in a cloud sandbox. Every finding it reports has been independently reproduced and verified.

For the rewrite, Rashid runs `/code-review ultra` in the repository, signed in with a claude.ai account. For everyday edits he uses `/code-review` and adjusts the effort argument.